**Baseline numbers are in for our Claude latency search. How do I tighten up the cost forecast for the rest?**

Price the baseline, your current setup, from its measured cost per request. For every other configuration (a combination of model, effort level and thinking setting), run a check that the Claude API accepts it: about twenty requests spread over your task types. Read just three things from that check: acceptance, tokens and seconds. Quality is left to the eval.

The plan should also say which limit binds, dollars or minutes. Keep the forecast current after that by re-pricing from what each stage of the search cost.